Olu wrote a local tool that Claude calls to read project files. During an isolated session in the Claude Desktop Code tab, the tool keeps reporting the old file contents, although Claude has already edited them.

His tool is a stdio MCP server, and the session has **Worktree** on, so Claude edits a Git worktree, an isolated copy of the project. In that setup, stdio MCP servers from `.mcp.json`, `~/.claude.json`, and plugins start in the main checkout, meaning the original project folder. Some sessions start them in the worktree instead, such as an SSH session opened on a subfolder of the repository.

Each server's `CLAUDE_PROJECT_DIR` variable points at the folder it starts in, so Olu can read that variable to see which case applies. To run the servers in a worktree, he starts the session from his terminal with `claude --worktree`.